A freelance developer has agreed to put a Zoom-powered support bot on a furniture retailer's website, and she wants an overview of the moving parts before she reads any long documentation. The Zoom plugin fits this need. It is a partner-built Claude plugin in the GitHub repository anthropics/knowledge-work-plugins, made for planning, building and debugging Zoom integrations. Its README says that it routes users into the right Zoom references without making them read the whole doc tree first.

For her project, the relevant part is the plugin's virtual-agent skill, which includes an "Architecture and Lifecycle" reference for Zoom Virtual Agent integrations. She can find it at this path in the repository:

```text
partner-built/zoom-plugin/skills/virtual-agent/concepts/architecture-and-lifecycle.md
```

The reference lists the architecture layers, a seven-step lifecycle and notes on version drift in naming.